**Q: Is a plain `openssl verify` of `tls.crt` against my CA good enough for a Claude Enterprise MCP tunnel, or are there flags I'm missing?**

Use the full set of flags. With OpenSSL 3, run this where you keep `ca.crt` and `tls.crt`:

```bash
openssl verify -CAfile ca.crt -no-CApath -no-CAstore -x509_strict -purpose sslserver \
  -auth_level 2 -verify_hostname docs.abc123.tunnel.anthropic.com tls.crt
```

Swap `docs.abc123.tunnel.anthropic.com` for the hostname of one of your routes. The trust check passes when the output is `tls.crt: OK`.

That result is one of three that a server certificate you issued needs; the hostname and key checks must pass too. The command also reads only local files, so it doesn't confirm that the certificate authority (CA) is active on the tunnel.